**Can I run an MCP Inspector CLI command while the web UI is open, or will they corrupt the shared secrets file? And do I need to chmod it myself?**

Running both is safe. Concurrent MCP Inspector processes serialize on a lock that sits beside the secrets file, and each one verifies a write by reading it back.

Permissions are handled for you as well. The Inspector writes the file with mode `0600` and tightens it again at startup. Sometimes it can't, for instance when another user owns the file or it is on a read-only mount. In that case both the log and the settings footer in the web client report the problem.